The Loops plugin in the Claude marketplace brings Loops tasks into Claude. Its listing names three kinds of work specifically: managing contacts and mailing lists, sending transactional emails, and working with events. The listing then widens the scope, saying that users can also "access everything else available through the Loops API", and that all of this is done without leaving Claude.